**Only a card appears while a file is open**

Noor reads a contract draft in the panel beside her Claude conversation and asks for her firm's scheduling board. The board usually opens in that panel. This time only a card appears in the chat, and she reports it to the developer as a bug.

The board is an MCP App whose view, one rendered instance of its UI, lists `fullscreen` but not `inline` in `availableDisplayModes`. Claude opens a new view for each tool call. If such a view arrives while the side panel shows something else, such as a file or another connector's view, it waits behind its card in the conversation.

Noor can open the view from the card. The developer should know that a view can stop running behind its card, and that it starts from the app's HTML when it loads again.